Editing the prompt, having a panel cover it, or losing either the connection or a separate recorder program now ends dictation in Claude Code with an explanation of the reason. Sending the prompt ends it too. These stop rules were introduced in version 2.1.332 of Claude Code and belong to its tap-mode voice dictation.